Copying tokens out of a web page and generating certificates by hand has become the slowest part of deployments for a developer who maintains an inventory assistant for a furniture retailer. His cloud VM has a metadata server that issues identity tokens, and he would like the machine to do this work itself.

For MCP tunnels on Claude Platform (research preview), programmatic access does this, and it is the recommended way for a host to authenticate to the Tunnels API. The tunnel's setup component uses Workload Identity Federation to fetch the tunnel token, generate a certificate authority (CA) and server certificate, and register the CA with Anthropic.

The condition is that the host has an OIDC identity provider, such as a cloud VM metadata server or SPIFFE. His VM qualifies. A host lacking one has to follow the manual flow, without programmatic access.